Whether the current user may record a Zoom meeting to disk is answered in two steps by the Windows Meeting SDK example in the partner-built Zoom plugin. Step one asks the `IMeetingRecordingController` if local recording is supported at all, and the check returns false when it is not:

```cpp
if (!g_recordController->IsSupportLocalRecording()) {
    std::cout << "Local recording not supported" << std::endl;
    return false;
}
```

Step two asks whether recording can start, passing `false` to mean a local recording and `0` to mean the current user. That second call is:

```cpp
SDKError err = g_recordController->CanStartRecording(false, 0);
```